Archiving a beta MCP tunnel in Claude Enterprise still leaves credentials on the machines that ran it, and each old install needs them deleted. Any command mentioning the replacement install, `mcp-tunnel-3`, is off limits for this cleanup. Docker Compose users remove the old `data/` directory, giving its full path. Helm users remove the old Secret, whose default name and default namespace are both `mcp-tunnel`.